A stock quote bot built on Claude calls a lookup function, and its developer has been flattening the call, the result and the reasoning into one assistant message when saving eval transcripts. Reading them back, he cannot see which step went wrong.

Trace files in the `/claude-api build-eval` layout, `traces/<id>_rep<k>.json`, keep these steps apart. Each tool call is its own `{role: "tool_call", name, content}` entry, with the pretty-printed arguments as `content`. Each result is `{role: "tool_result", content}`. Extended thinking goes in the optional `thinking` field on the assistant or `tool_call` turn it preceded.

```json
[
  {"role": "tool_call", "name": "get_quote",
   "content": "{\n  \"symbol\": \"AAPL\"\n}",
   "thinking": "Need the current price."},
  {"role": "tool_result", "content": "{\"price\": 187.42}"},
  {"role": "assistant", "content": "AAPL is trading at $187.42."}
]
```

In this excerpt the thinking came before the lookup, so it sits on the `tool_call` turn.